**Recognizing Claude Code page fetches on your server**

If your site receives a request that asks for Markdown ahead of HTML and carries a `User-Agent` value starting with `Claude-User`, it matches the headers that Claude Code's WebFetch tool sends. The Markdown preference travels in the `Accept` header. It lets a server with content negotiation answer with a Markdown version of the page directly. For identification, match on the start of the `User-Agent` header, because `Claude-User` is its beginning.